To keep a job, an estimator agrees to lower the unit price while the part, quantity and delivery stay the same. Her general manager will read the revised quote, and she is tempted to make the drop look like a cost saving.

Anthropic's Claude for Manufacturing plugin addresses this in its `quote-build` skill with the rule "Margin concessions are shown, never absorbed." If a revision is a price drop with no change in scope, then margin moved. The change record, the log kept for each revision, says so explicitly with the before and after, and it does not present the lower price as though a cost had changed.

The skill gives two reasons. The estimator needs to see the margin line move to know how much room is left before the next round. The manager needs to see it to know what the job is actually worth.